**The "What's new in Claude Opus 5.6" page: new compared to what? I figured it would list every difference from whichever older Claude model I happen to be on.**

It compares against one model, Claude Opus 5.5. Anthropic's "What's new in Claude Opus 5.6" page (platform.claude.com/docs/en/models/opus-5-6/whats-new-opus-5-6) describes Claude Opus 5.6 through its changes from Claude Opus 5.5, so read each item as a difference from that version.

A team already running Claude Opus 5.5 gets a comparison that matches its starting point. A team on an earlier model should keep in mind that the page's baseline isn't the model it runs today. The same caution applies to prompts: if yours were written for a model earlier than Claude Opus 5.5, read "Prompting Claude Opus 5.5" before "Prompting Claude Opus 5.6".